**We call Claude Managed Agents from several languages. How do I write "no more budget" for a session in each one?**

A session budget in Claude Managed Agents (beta) is removed by passing `"budget": null` in a session update, and each SDK spells that null in its own way:

| Client | Syntax |
| --- | --- |
| Python | `budget=None` |
| TypeScript | `budget: null` |
| Ruby | `budget: nil` |
| Go | `Budget: param.NullStruct[anthropic.BetaManagedAgentsBudgetLimitParam]()` |
| Java | `.budget(Optional.empty())` |
| C# | `Budget = null` |
| PHP | `requestOptions: ['extraBodyParams' => ['budget' => null]]` |
| CLI | `--budget null` |
| Rust | `.budget(Nullable::Null)` |

PHP stands out because the null travels through `extraBodyParams` in the request options. Whichever client you use, removal resumes work that paused at the cap, and the budget cannot be added back to that session.